Saving time while keeping legal processes accurate is the goal for teams that handle contract review, litigation preparation, or regulatory work. Having Claude summarize the documents and extract their key information serves that goal, and the use case is known as legal summarization. Developers who want to study an example implementation can open https://platform.claude.com/cookbook/capabilities-summarization-guide, the summarization recipe in the Claude Cookbook.